**Decision guide: from Zoom OAuth symptom to fix**

The OAuth runbook in the partner-built Zoom plugin for Claude links common Zoom OAuth symptoms to their causes. Find the symptom and apply the matching check.

**Does the token request return a 404 or HTML?** Look at which endpoint the request goes to. Zoom splits OAuth across the authorize URL, `https://zoom.us/oauth/authorize`, and the token URL, `https://zoom.us/oauth/token`.

**Is the error 4709?** That number signals a redirect mismatch, and the fix is the exact redirect URI. Compare the `redirect_uri` sent in the token exchange with the Marketplace configuration, part by part: scheme, host, path and trailing slash. All four must match exactly.

**Is it 4702 or 4704?** Both mean invalid client. The request used the wrong client credentials or the wrong app.

**Is it 4733 or 4734?** These are code errors. The auth code has expired or is invalid, so restart the consent flow.

**Are scopes missing?** Scopes are the permissions attached to the app. Verify that the required ones have been added, then re-authorize. The runbook calls for re-authorization after any scope change, and it also says to make sure that the app type supports the requested behavior.

**Does auth fail only intermittently?** Examine how the app stores refresh tokens. The runbook treats them as rotating credentials and says that using stale ones causes intermittent auth failures later. Persist the new refresh token returned by each refresh response.